How much bookkeeping does a switchable "delegate everything" setting need? The developer of a board game rules checker has scattered it over several globals and two separate histories, one for chat and one for reminders.

Anthropic's orchestration mode example for the Claude API (Python SDK, model `claude-opus-5-6`) keeps it in one class. An orchestration mode is a session-level switch that makes fanning work out to parallel subagents the default.

```python
class ModeAgent:
    def __init__(self, model: str, mode_on: bool = True):
        self.model = model
        self.mode_on = mode_on
        self.messages: list[dict] = []
        self._mode_announced = False
        self._exit_pending = False
        self._turns_since_reminder = 0
```

`mode_on` starts `True` unless the caller says otherwise. The private fields record whether the model has been told, whether an exit notice is owed, and how many turns have passed since a reminder. One `self.messages` list holds everything across `turn()` calls, including the reminders, which are mid-conversation system messages and need a supported model and platform. Fan-out multiplies token usage.